A developer at an asset manager assumes that building a long Word report from spreadsheets and notes means writing scripts. He wants to see how the files actually get read and written.

Anthropic's initiating-coverage skill, in the anthropics/financial-services repository, takes another route for Task 5 (Report Assembly). After verifying prerequisites, Claude is told to load `references/task5-report-assembly.md` for detailed instructions. It then uses its built-in skills. The DOCX skill creates and manipulates the Word document and inserts the Task 4 .png charts. The XLSX skill reads the Excel data from Tasks 2 and 3, the financial model and its valuation tabs. The Read tool opens the markdown files from Task 1 (company research) and Task 3 (valuation analysis). The skill says to use DOCX and XLSX skills, "NOT Python libraries", and actual file operations: read .md, .xlsx and .png files, and write a .docx file.